To show finished and unfinished steps on an HTML page, skills in Anthropic's small-business plugin put each step in a label around a checkbox. Every checkbox is `disabled`, and a finished step adds `checked`:

```html
<label><input type="checkbox" checked disabled> Bank feed reconciled</label>
<label><input type="checkbox" disabled> Payroll posted</label>
```

These labels follow a progress line, which in the sample is `<p class="checklist-progress">3 of 9 done</p>`. The line and the labels together sit inside `<div class="checklist">`, the checklist component specified in the plugin's `shared/artifact-style.md`.